**One of our customers was approved for the Cyber Verification Program. Does our platform now hold that approval?**

They use Claude through us, under our organization, so I figured it attaches to our account.

**Answer:** It stays with the customer. An end customer's approval for an Anthropic program, such as the [Cyber Verification Program](https://support.claude.com/en/articles/14604842), belongs to them and not to the platform through which they reach Claude. Their requests arriving under your organization doesn't make the approval yours.

There is a related requirement on your side. When an end customer uses an Anthropic program through your platform, a user profile is required for their requests. That is the Claude Platform record you create once per customer, and you send its ID on every request you make for them.